Data Safety Monitoring Board is shortened to DSMB, System Organ Class to SOC, and Medical Dictionary for Regulatory Activities to MedDRA. Common Terminology Criteria for Adverse Events becomes CTCAE. An Adverse Event is written AE, a Serious Adverse Event is written SAE, and a Suspected Unexpected Serious Adverse Reaction is written SUSAR. All seven safety-related pairings are given as examples in the abbreviation list of Step 4 of the clinical trial protocol skill, which Anthropic publishes in its life-sciences GitHub repository for generating protocols for medical devices or drugs.